The same web address shows up three times in a row in Pieter's log. He integrates third-party APIs, keeps a record of the pages that Claude Code pulls down, and suspects a loop.

His log comes from a Claude Code `PreToolUse` hook, a handler that runs before a tool call, matched on `WebFetch`. That tool's `tool_input` has `url`, the address to fetch, and `prompt`, the prompt to run on the fetched content. On Claude Code v2.1.290 or later it can also include `offset`, an optional number of characters to skip from the start of the page. Claude sets it to keep reading a long page. If Pieter logs `offset` beside `url`, he can tell a continuation from a true repeat.

```json
{
  "hook_event_name": "PreToolUse",
  "tool_name": "WebFetch",
  "tool_input": {
    "url": "https://example.com/api",
    "prompt": "Extract the API endpoints",
    "offset": 100000
  }
}
```